To have Code Review treat PR Steward's pushes differently in one repository than in the rest of a Claude organization, make the choice for that repository, since it wins over the organization's setting. With both Claude Code features on, open **Organization settings > Claude Ship** and click **Edit** next to the repository. For the whole organization, look beneath the **Steward** switch on the same page. In either place the control is named **Skip reviews of Steward's own pushes**. Turning it on can let PR Steward's commits merge with no review.